Seeing a Claude Managed Agents (beta) turn from its very first event depends on timing, because anything that happened earlier than the connection is not delivered on the stream. A TypeScript client thus awaits the stream, and only with it open sends the message that starts the work. This order is called stream-first:

```typescript
const stream = await client.beta.sessions.events.stream(session.id); // step 1
await client.beta.sessions.events.send(session.id, {                 // step 2
  events: [{ type: "user.message", content: [{ type: "text", text: "Run the test suite" }] }],
});
```